One number in a grading report looks odd to a platform engineer, who wants to trace it back to where it was first recorded. He also wants to separate the time spent doing the task from the time spent judging it.

In the skill-creator plugin (anthropics/claude-plugins-official), `grading.json` is the grader agent's output, and two of its fields come from other files. `execution_metrics`, which covers tool usage and output size, comes from the executor's `metrics.json`. `timing`, the wall clock timing, comes from `timing.json`. A questionable tool count can be compared with `metrics.json`, and a questionable duration with `timing.json`. The `timing` object splits the time into three fields, shown here with the schema's sample values:

```json
"timing": {
  "executor_duration_seconds": 165.0,
  "grader_duration_seconds": 26.0,
  "total_duration_seconds": 191.0
}
```